Two kinds of research go into preparing every external meeting in the weekly briefing: account research and contact research on the people attending. Claude is instructed to carry these out in parallel, in these words:

```
3. For each external meeting, run account research and contact research on attendees in parallel.
```

The instruction belongs to the Common Room plugin's weekly-brief command, which Anthropic's knowledge-work-plugins GitHub repository holds among its partner-built plugins.